**Fields of a Files API error body**

A Files API error response is a JSON object with three top-level fields: `type`, set to `"error"`; `error`, an object with its own `type` and a `message`; and `request_id`. For a `file_id` that doesn't exist or that the caller can't access, the status is 404 and the inner `type` is `not_found_error`:

```json
{
  "type": "error",
  "error": {
    "type": "not_found_error",
    "message": "File `file_011CNha8iCJcU1wXNR6q4V8w` not found."
  },
  "request_id": "req_011CQFYcrRp7mCHLDsAYT8Qt"
}
```